**We have several evals for our Claude app and can only iterate on one of them. How do I choose?**

Pick the eval, or the slice of one, that gives the most signal per token. For hill-climbing (changing the app, re-running the eval and repeating), three properties determine that:

- The mechanism you are tuning actually drives the score. Disable it and re-run to check.
- Run-to-run variance is low even at small rep counts, so that a win stands apart from noise.
- The mechanism is inspectable, so you can see why a variant won, for example through an artifact it wrote and reused or a tool-call trace.

Compare your candidates on all three before committing rounds to one.